Felix evaluates open-source libraries for his company and wants Claude Code to summarize each clone non-interactively. His workaround has been deleting the `.claude` folder and `.mcp.json` from every clone beforehand, so the authors' configuration can't take effect.

A flag keeps the settings files and server list out without touching the clone. Before running `claude -p` in a repository you didn't write, pass `--setting-sources user`:

```bash
claude -p --setting-sources user
```

Claude Code then reads neither the project's settings files nor its `.mcp.json`. In an SDK session, the equivalent is setting `settingSources` without project settings. This matters because an untrusted folder isn't inert: by default, a `claude -p` session in a never-trusted folder uses the hooks, `env` block and helper commands in the project's settings files, and connects `.mcp.json` servers without asking.